# How to Avoid Deprecated MCP Features in a New Implementation

Protocol version `2026-07-28` of the Model Context Protocol (MCP) deprecates three features: roots and sampling, which are client features, and protocol logging, which is a server feature. New implementations should use the alternatives below.

**Step 1: Establish which version is in play.** MCP servers advertise their supported protocol versions and capabilities through `server/discover`. Implementing it is mandatory for servers, and a client may send it ahead of any other request. A response for this version includes the field below:

```json
"supportedVersions": ["2026-07-28"]
```

**Step 2: Replace roots.** When a server needs to know which directories or files to work with, pass them in one of three ways:

- as tool parameters (tools are executable functions that a server exposes),
- as resource URIs (resources are data sources that a server exposes),
- through server configuration.

**Step 3: Replace sampling.** Sampling was the way to request LLM completions through the client. MCP defines no replacement for that route, so an implementation that needs completions should integrate directly with LLM provider APIs.

**Step 4: Replace protocol logging.** A server that uses the stdio transport, which communicates over standard input/output streams on the same machine, can log to `stderr`. OpenTelemetry is the other recommended alternative.

| Deprecated as of `2026-07-28` | Side | Use instead |
|---|---|---|
| Roots | Client | Tool parameters, resource URIs or server configuration |
| Sampling | Client | Direct integration with LLM provider APIs |
| Logging | Server | `stderr` for stdio servers, or OpenTelemetry |

Of the three, sampling is the one for which the protocol explicitly offers no substitute of its own.